Skills over MCP, which lets MCP servers give Claude skills (instructions for doing a task well) alongside their tools, has a scheduled change of default. The Claude changelog says it turns on by default for eligible Team and Enterprise members on January 21, 2027. It was off by default on those plans at general availability, and admins can keep it off by changing two settings before that date.